`clearWebView(options)` is a method of the Zoom Apps SDK (`@zoom/appssdk`), listed under Layers APIs in the API reference of the Zoom plugin's `zoom-apps-sdk` skill, in the GitHub repository anthropics/knowledge-work-plugins. Its options object carries a `webviewId`, the string that identifies a web view. The reference shows the call awaited, with `'my-view'` as the identifier:

```javascript
await zoomSdk.clearWebView({ webviewId: 'my-view' });
```

No other field appears in the documented example.